**Odd one: code that Claude runs in Chat can't see our project's folders, though the chat is inside the project. We did tighten some tool policies recently. Related?**

Quite possibly. In Claude Desktop on third-party (3P), the advanced file analysis sandbox, where Chat runs code, normally sees the project's folders read-only. It doesn't see them in a conversation that starts while a rule for `"Read"`, `"Grep"`, or `"Glob"` is set in any of these places:

- `disabledBuiltinTools`
- `builtinToolPolicy`, with a value other than `"allow"`
- Claude Code's own managed settings on the device, as a deny or ask rule

Check all three. The condition concerns rules in place when the conversation starts, so start a new conversation after you change them.